**Changing the model for one session or for new sessions too**

From a phone or browser connected to a local Claude Code session, decide first how far a model change should reach. For a change limited to the session you are in, use the model control on the device. For a change that also becomes your default for new sessions, send `/model <name>` from the device to an interactive session. In both cases Claude Code runs the session on the model you picked. This is part of Remote Control and needs Claude Code v2.1.238 or later.